**Q: My script spots rate limiting in Claude batch results by checking whether the error text says "Rate limited". It works today, so is there any reason to change it?**

Yes, change it. In an errored Claude API Message Batch result, the nested error object's `message` is a human-readable explanation, and its wording can change, so code shouldn't match on it. The field to test is `type`, which gives the broad category of the error. For rate limiting that value is `rate_limit_error`. In Python, with `item` as one parsed results line:

```python
if item["result"]["type"] == "errored":
    err = item["result"]["error"]["error"]
    if err["type"] == "rate_limit_error":
        print(item["custom_id"], err["message"])
```

Printing `message` for a person to read is fine.